So far, a kayak tour operator's Claude chatbot has only been tried from a Python prompt, one call at a time. The developer has `chatbot.py` and `config.py` from Anthropic's customer support agent guide and wants a chat screen that the owner can try.

The guide's answer is a third file, `app.py`, built on Streamlit, a Python framework. It imports `streamlit as st`, the `ChatBot` class that wraps the Anthropic SDK calls, and `TASK_SPECIFIC_INSTRUCTIONS`. A `main()` function sets up the chat interface. The opening and closing lines are:

```python
import streamlit as st
from chatbot import ChatBot
from config import TASK_SPECIFIC_INSTRUCTIONS


def main():
    st.title("Chat with Eva, Acme Insurance Company's Assistant🤖")
    ...


if __name__ == "__main__":
    main()
```

The rest of `main()` seeds the message history, displays it and handles input. The program starts with:

```bash
streamlit run app.py
```